One call to `$client->messages->create(...)` in the Anthropic PHP SDK can execute your middleware three times under the default setting of up to two retries. The reason is placement: middleware sits within the retry loop, so each HTTP attempt passes through it. Middleware can also trigger a retry deliberately. An ordinary exception would go straight to your code as thrown (a PSR-18 `ClientExceptionInterface` is instead handled as a connection error), but the SDK repeats the attempt when middleware throws `Anthropic\Core\Exceptions\RetryableException`. Once the retries are used up, your code receives that same exception, unmodified.